To propose a useful change to a Claude-powered app during eval hill-climbing, a subagent needs evidence, a goal and limits. The evidence is the current artifact plus train-split transcripts and their `results.jsonl` rows, each carrying the full `grade` dict. The goal is the target metric with its direction, higher or lower. The limits are the guardrail metrics to hold, the off-limits list, the noise floor on the metric and a ban on referencing test cases. All of this goes into the analyzer prompt.